For `egress.mode`, self-hosted Claude Managed Agents on Kubernetes needs an explicit value when you upgrade from 0.14.0 or earlier: `helm upgrade` requires it. Add it to every sandbox values file (such as `cma-values.yaml`), not only one of them. The value that preserves the old default is `publicInternet`, used together with `egress.clusterCIDRs` and `egress.cmaServer`.